**Is the source type `"file_id"` or `"file"`?**

*Python SDK, Files API image. I wrote `{"type": "file_id", ...}` from memory and now doubt it.*

The type is the string `"file"`, and `file_id` is the key next to it. Sending the image takes two steps: upload it from a file opened in binary mode, then pass the result's `.id` to `client.messages.create`.

```python
import anthropic

client = anthropic.Anthropic()

with open("vision-example.jpg", "rb") as f:
    file_upload = client.files.upload(file=("vision-example.jpg", f, "image/jpeg"))

message = client.messages.create(
    model="claude-opus-5-6",
    max_tokens=1024,
    messages=[
        {
            "role": "user",
            "content": [
                {
                    "type": "image",
                    "source": {"type": "file", "file_id": file_upload.id},
                },
                {"type": "text", "text": "Describe this image."},
            ],
        }
    ],
)
print(message.content)
```

File sources are unavailable on Amazon Bedrock and Claude Models on Google Cloud (Google managed), which take only base64 images.